A team that drafts book-length manuscripts offline may want each response to run far longer than usual. For Message Batches, the Claude API's asynchronous way of running Messages API requests, a `max_tokens` cap of 300,000 is available as a beta on supported models. It does not cover Claude Opus 5.6 or Claude Sonnet 5.6. With a supported model chosen, the Java developer requests the larger cap by naming the beta on the batch's outer builder:

```java
.addBeta("output-300k-2026-03-24")
```